Where did the extra tokens go, if output on Claude Opus 5.5 ran from 468–495 at the lowest setting to 3,352–6,835 at the highest? They did not lengthen the answer: the prompt fixed its size, and the reply held near 400–480 tokens throughout. The growth was in thinking. This was the pattern in Anthropic's three-run effort sweep, which sent one prompt through the Claude API at each effort level from `low` to `max`. Other prompts and models produce other counts.